To hand retrieved documents to an agent in Claude's Managed Agents as search results, deliver them as the output of a tool. The event that returns a custom tool's output, `user.custom_tool_result`, is a valid carrier, whereas the `user.message` event is not. Developers moving a design over from the Messages API therefore lose the top-level option and need to route each `search_result` block through a tool result.